**Quick one: my server Deployment is called `cma-onprem`. Which Helm value covers that when going from 0.15.0 to the current self-hosted Claude Managed Agents release, and can I drop it afterward?**

The value is `earlierNames`, and it stays. On Kubernetes, an upgrade from 0.15.0 or earlier needs it in the server values file (`cma-server-values.yaml`), because `helm upgrade` requires it. Choose by the name of the server's Deployment:

- `cma-onprem`: set `earlierNames` to `true`.
- `cma-server`: set `earlierNames` to `false`.

Yours is `true`. It is not a one-time migration switch, so keep it in the file for later upgrades too. With `true`, the commands that you run against the deployment have to use the earlier object names.